Users of a fantasy-football analysis app often return after a week. Its developer discards each stored container ID as soon as the `expires_at` timestamp passes, and so rebuilds the workspace on nearly every visit.

She is throwing IDs away too early. On the Claude API, programmatic tool calling (Claude's code calling your tools, with code execution version `code_execution_20260120` or later) runs in code execution containers, and these expire 30 days after creation. After about 5 minutes of inactivity a container is checkpointed. Sending a request with its ID inside the 30-day window restores it.

The `expires_at` value returned in the response's `container` field is a shorter rolling timestamp and doesn't report the 30-day limit. She now records when each container was created and passes its ID in the `container` parameter until 30 days have gone by.